**An earlier Claude Code transcript that the session picker doesn't show**

Sometimes Claude Code preserves a session's previous transcript by setting it aside, which means it is neither overwritten nor deleted at that moment. You won't find such a copy in the session picker, and it is removed after the `cleanupPeriodDays` retention period. Look for it directly under `~/.claude/projects/<project>/`, where it carries one of two name patterns: `<session>.jsonl.superseded-<timestamp>` or `<session>.orphaned-<timestamp>-<suffix>.jsonl`.